A grant-writing tool has a nightly job that should report which client companies Anthropic has cleared for zero data retention (ZDR). Every row comes back blank, including a client that says it was approved.

Two avoidable mistakes produce a Claude API response with no approval status. The first is using the list call for user profiles (the records a platform keeps per end customer), which never returns the status. The second is sending a beta whose name starts with `user-profiles-`, because some of those betas leave the status out.

The job should retrieve each user profile by its ID and send no `user-profiles-` beta. In Python:

```python
client = anthropic.Anthropic()

profile = client.user_profiles.retrieve(profile_id)

print(profile.programs)
```

If the data retention exemption's status is still missing or isn't `active` after that, the client's requests stay in the workspace with 30-day retention.